**Can I append follow-up user text straight to `messages` in the async tool loop tutorial?**

Not safely with the helper as written. Anthropic's Python tutorial program for the Claude Messages API sends one user message at the start, and its helper assumes the last message holds only results:

```python
def add_results(results: list[ToolResultBlockParam]) -> None:
    if last_results:
        messages.pop()
    for result in results:
        last_results[result["tool_use_id"]] = result
    messages.append({"role": "user", "content": list(last_results.values())})
```

`last_results` holds results that no stored response has followed yet. When it has entries, the helper removes the last message and rebuilds it from results alone, so user text placed there disappears.

To accept more messages, store the user's text separately from the results. Make the helper responsible for building each `user` message, with the results first and the text after them.